**For the Enterprise Frontier Safeguards bucket roles, is the source identity just the last part of the role name?**

That holds for three roles and fails for two. A source identity (`sts:SourceIdentity`) is the value that Anthropic sets when it assumes a role, and the Enterprise Frontier Safeguards CloudFormation template lets each role accept only values naming its purpose:

- ingest: `anthropic-efs-ingest`
- read: `anthropic-efs-read`
- verify: `anthropic-efs-verify`
- media-erasure: `anthropic-efs-purge`
- maintenance: `anthropic-efs-maint-manifest`, `anthropic-efs-maint-rewrite`, `anthropic-efs-maint-reclaim` or `anthropic-efs-maint-backstop`

So the media-erasure role uses "purge" instead of its own name, and the maintenance role takes four values where the others take one. If you turn on CloudTrail data events for the bucket to record the deletes that roles make, each event names the role and its source identity.